# Code Review: An MCP Client's Retry After Elicitation

This review covers a Model Context Protocol (MCP) client on protocol version 2026-07-28. The client called `bookVacation` with `id` 1. The server asked for user input (elicitation), placing its request under the key `bookingConfirmation` in `inputRequests` and including `"requestState": "opaque-string-from-the-server"`. The submitted retry looked like this:

```json
{
  "jsonrpc": "2.0",
  "id": 1,
  "method": "tools/call",
  "params": {
    "name": "bookVacation",
    "inputResponses": {
      "answers": { "action": "accept", "content": { "confirmBooking": true } }
    }
  }
}
```

**Comments**

1. The `id` is reused. A retry is sent with a new JSON-RPC `id`.
2. The `arguments` are gone. The retry repeats the original request, so it carries both the tool `name` and its `arguments`.
3. The key `answers` matches nothing. Each entry in `inputResponses` uses the key the server chose in `inputRequests`.
4. `requestState` is missing. When the server includes one, the client echoes the exact value.
5. There is no `_meta`. Clients declare their elicitation modes in each request, so the retry needs the capability too, alongside the protocol version and client info.

**Revised**

```json
{
  "jsonrpc": "2.0",
  "id": 2,
  "method": "tools/call",
  "params": {
    "name": "bookVacation",
    "arguments": {
      "outboundFlight": "EX101",
      "returnFlight": "EX102",
      "hotelId": "beachfront-hotel"
    },
    "inputResponses": {
      "bookingConfirmation": {
        "action": "accept",
        "content": { "confirmBooking": true, "seatPreference": "window" }
      }
    },
    "requestState": "opaque-string-from-the-server",
    "_meta": {
      "io.modelcontextprotocol/protocolVersion": "2026-07-28",
      "io.modelcontextprotocol/clientInfo": {
        "name": "example-client",
        "version": "1.0.0"
      },
      "io.modelcontextprotocol/clientCapabilities": { "elicitation": {} }
    }
  }
}
```

The server's results carry their own `_meta`, where `"io.modelcontextprotocol/serverInfo"` gives the server's `name` and `version`, for example `travel-server` and `1.0.0`.